**Highest Opus version for web tasks on Amazon Bedrock**

Claude Opus 5.5 is as far as the Opus line goes for browser control on Amazon Bedrock, alongside Opus 5 and Opus 4.8. Sonnet stops at 5.5 (plus Sonnet 5), Fable at 5.1 (plus Fable 5) and Mythos at 5.1 (plus Mythos 5), and Haiku 5.5 is included. Opus 5.6, Sonnet 5.6, Fable 5.2 and Mythos 5.2 work on the Claude API but are missing here. This is the Messages API list for the browser use tool, `browser_toolset_20260801`, and it shouldn't be confused with the separate Amazon Bedrock (bedrock-runtime) list.